# Briefing: merchant flows and their tools in commerce-agents

**Subject.** The tools that `/add-commerce-flow`, a command in the commerce-builder Claude Code plugin (repository anthropics/commerce-agents), wires when it adds one of the five merchant flows to a merchant agent.

**The flow with no staging tool.** `performance-insights` calls `get_business_snapshot`, `query_metrics` and `get_campaign_performance`, and it gains `run_analysis` only when `enable_analysis` is set. Its one presentation tool is `present_metrics`.

**The four flows with a `stage_*` tool.** These are the tools whose names begin with `stage_`, and each of the four flows lists `present_change_preview` among its presentation tools.

- `inventory-operations` uses `get_inventory_alerts`, `get_order_issues`, `get_pending_changes` and `stage_inventory_action`. Besides the change preview, it presents with `present_digest`.
- `catalog-listings` uses `search_listings`, `get_listing` and `stage_listing_update`, and `present_change_preview` is its only presentation tool.
- `pricing-promotions` has two staging tools, `stage_price_update` and `stage_promotion`, alongside `get_pricing_context`. It also presents with `present_metrics`.
- `marketing-campaigns` uses `get_campaign_performance`, `get_listing` and `stage_campaign`, and it too adds `present_metrics`.

**Base tools.** Six tools are on every merchant agent regardless of flow: `load_skill`, `apply_change`, `discard_change`, `save_memory`, `recall_memories` and `present_suggestions`.

**Extra work to plan for.** The first flow that brings a `stage_*` tool also requires the backend's `apply_change` and `discard_change`, the guardrails, and the approval surface taken from the project's decision record, which is the `## Commerce agent decision record` section of its `CLAUDE.md`. The rules for these are in the commerce-merchant-operations skill.